Marisa runs desktop IT for an engineering firm whose Claude usage is billed through AWS. She has a test laptop with Claude Desktop installed and wants it to call Claude models on Amazon Bedrock, but she would rather fill in a form than write a settings file by hand.

Claude Desktop on 3P, the deployment that sends inference to a third-party provider, has an in-app configuration window for this job. On her evaluation device, Marisa does three things:

1. She chooses **Developer > Configure Third-Party Inference…** to open the window.
2. In the **Connection** section, she sets **Inference provider** to **Bedrock**.
3. In the **Bedrock credentials** card, she fills in the connection fields, such as credential kind and AWS region, for the authentication approach her firm chose.

She can then add models and export the result for the rest of the fleet.